To get a first agent version running on Claude Managed Agents, the environment comes first, the agent second and the session third, and only then is the outcome (the definition of done) kicked off, using the founder's first test case, eval case 1. The founder receives a Console link for the API key's workspace while Claude follows the stream. Anthropic's launch-your-agent skill prescribes this order for the step it calls Launch v0.